The maker of a text adventure game wrote a routine that squeezes old story turns into a recap whenever the history grows long, and now wants the platform to do it. Compaction at a token threshold on the Claude Messages API fits: once the prompt reaches a size called the trigger, a summary is written and returned in a compaction block.

Two numbers frame the setting, as Anthropic tested it on Claude Haiku 5.5. The default trigger is 150,000 tokens, and the lowest allowed trigger is 50,000 tokens. A game that recapped at 30,000 tokens therefore can't copy that threshold, and 50,000 is the closest available value. Leaving the default has a cost on Claude Haiku 5.5, where prompts over 100,000 tokens are billed at long context prices, so a lower trigger is worth setting on purpose.